Book-length jobs make the requests of a translation agency's assistant heavy, and its developer wants to send less of the model's old reasoning. The assistant uses Claude Sonnet 5.5 on the Claude API.

Claude Sonnet 5.5 has preserved thinking, a check that validates replayed `thinking` blocks against the conversation that produced them. The check accepts any contiguous window of the original blocks and nothing else, so trimming happens only at the ends. With blocks numbered 1 to 8, these are accepted:

- 4 to 8, with the oldest run dropped
- 1 to 5, with the newest run dropped
- 3 to 6, with both ends dropped

Sending 1, 2, 7 and 8 fails. Adjacent thinking blocks within one turn count as one block. When the history contains a compaction block (a server-side summary), a cut from the front begins with the oldest thinking after that block.